**Strip in-progress tool results before a thread replay?**

*Using async tools on a Claude message thread. When I rebuild after `thread_not_found`, should I filter out `tool_result` blocks marked `status: "running"`?*

Keep them. A `"thread": {"type": "create"}` request in the message threads beta (`message-threads-2026-08-12`) accepts every result that a request without `thread` accepts. Running results, and later `tool_result` blocks for those same calls, belong in the conversation you replay.

Be aware that a continue request is stricter. If a later one carries such a block, it can return `thread_not_found` again, even immediately after your replay. A 404 at that moment usually suggests checking whether the API can store the conversation, but with async tool results in the request it doesn't always mean storage failed.